**Q: Safety write-up for Claude Opus 5.5. Does one exist, and where?**

Yes, and it's called the system card. The Claude Opus 5.5 system card documents the safety evaluations for the model and the deployment decisions made about it. It is published on Anthropic's main website, not under platform.claude.com:

https://www.anthropic.com/claude-opus-5-5-system-card

Be careful not to stop at a similar address. The URL https://www.anthropic.com/claude-opus-5-5, without the `-system-card` suffix, is the model's announcement. The card linked above is about Claude Opus 5.5 (Claude API model ID `claude-opus-5-5`), a legacy model released September 22, 2026 that is still available. Claude Opus 5.6, the current Opus model, is a different version.